The `/merger-model` command in the Investment Banking plugin of Anthropic's anthropics/financial-services repository gives Claude a one-sentence main instruction with two parts: load a skill, then build an analysis. The skill shares the command's name, `merger-model`, and the deliverable is a merger consequences analysis. In the command file, the instruction reads:

```
Load the `merger-model` skill and build a merger consequences analysis.
```